A design lead at a regional bank is tired of correcting colors and fonts in generated slides. He wants to package the company's style rules once so that Claude can apply them, and a colleague in treasury wants something similar for calculating financial ratios.

Both requests match Notebook 3 of the Claude Skills Cookbook, "Custom Skills Development", at `notebooks/03_skills_custom_development.ipynb` in Anthropic's anthropics/claude-cookbooks repository. A Skill is a package of instructions, executable code and resources that gives Claude a specialized capability, and this notebook teaches how to create one's own. It covers building a financial ratio calculator, creating a company brand guidelines skill and, as an advanced example, a financial modeling suite. It also covers best practices, linking to https://docs.claude.com/en/docs/agents-and-tools/agent-skills/best-practices, and security considerations.